The web fetch tool in Claude Code was introduced in version 0.2.53. It let Claude view URLs that the user pastes in. Claude Code is Anthropic's agentic coding tool for the terminal, operated through natural language commands. The web fetch tool came before web search, which was a separate capability added in version 0.2.105 with the note "Claude can now search the web".